`onRecordingStatus(RecordingStatus status)` is a handler in the `MeetingRecordingCtrlEventListener` template of the Zoom plugin's Windows Meeting SDK reference, kept in Anthropic's knowledge-work-plugins repository. It switches on five values: `Recording_Start`, `Recording_Stop`, `Recording_DiskFull`, `Recording_Pause` and `Recording_Connecting`. `Recording_DiskFull` means that recording stopped because the disk is full, and it is the one case written to `std::cerr` as an error. Other values fall to a default branch that prints the status.

```cpp
    case Recording_DiskFull:
        std::cerr << "Recording stopped - disk full" << std::endl;
        break;
```